**Version numbers across the Claude model families**

A version number in the Claude API belongs to particular model families, and no single version spans all five of them. Reading the current models by version shows three patterns.

Versions 5.2 and 5.1 belong to Fable and Mythos. These two families run in parallel, each offering 5.2, 5.1 and 5 with a 1M-token context window and 128K tokens of max output. The Fable aliases are `claude-fable-5-2`, `claude-fable-5-1` and `claude-fable-5`. Their `claude-mythos-*` counterparts carry the same numbers but are open to verified organizations only.

Versions 5.5 and 5.6 belong to the other families. Opus, Sonnet and Haiku each have a 5.5 model: `claude-opus-5-5`, `claude-sonnet-5-5` and `claude-haiku-5-5`. Only Opus and Sonnet have a 5.6 model, `claude-opus-5-6` and `claude-sonnet-5-6`. These five are all Active at 1M context and 128K output.

Plain version 5 appears in Fable, Mythos, Opus and Sonnet. Its alias ends in a bare `-5` with no minor number, as in `claude-opus-5` and `claude-sonnet-5`.

An alias is the short identifier that a request uses to name a model. Current aliases are lowercase and take the shape `claude-<family>-<version>`, with a hyphen where the friendly name has a dot. Sonnet illustrates both endings. Its four current, Active models are Claude Sonnet 4.6 (`claude-sonnet-4-6`), Claude Sonnet 5 (`claude-sonnet-5`), Claude Sonnet 5.5 (`claude-sonnet-5-5`) and Claude Sonnet 5.6 (`claude-sonnet-5-6`). Each accepts 1M tokens of context and returns up to 128K tokens, matching the current Opus models.

The shape helps with reading an alias, but it is not a recipe for making one. A family and version combined by guesswork can produce an incorrect ID, which causes an API error.